Omar runs Claude Code in Git Bash. A teammate showed him that `Shift+Up` makes Claude work harder on a task, but on his machine the keys do nothing. Another colleague, using Konsole, sees the window scroll.

The terminal is the likely cause. Apple Terminal, Git Bash, and Konsole are among the terminals that don't always pass `Shift+Up` and `Shift+Down` through to Claude Code. A second pair of shortcuts steps the effort level (the balance of token spend and capability) the same way: `Ctrl+X =` raises it and `Ctrl+X -` lowers it. Omar releases Ctrl before the second key.

Should the level still not move, he checks the requirements, which vary by version, model and provider. With a Claude subscription or Anthropic API key, for instance, the `Ctrl+X` keys need v2.1.323 or later. He can also choose a level with `/effort`.